**A 400 error on Claude Sonnet 4.6 with no `thinking` field**

A shared request template can succeed on Claude Sonnet 5 and fail with a 400 error on Claude Sonnet 4.6 when it has no `thinking` field. Sonnet 5 uses adaptive thinking in that case, while Sonnet 4.6 leaves thinking off. One cause to check is whether the template asks the Claude API to clear thinking blocks, since that fails whenever thinking is off. The feature is thinking block clearing, set in `context_management`.